A board of volunteers runs a marathon, and their FAQ bot works fine on Claude Opus 5.5 through the Claude API. Their organization has a zero data retention (ZDR) arrangement. The webmaster changes only the model ID to `claude-opus-5-6` and gets a 400 error, though the request settings are all valid.

The cause can lie outside the request body. Claude Opus 5.6 is a Covered Model, a status that the models its migration guide starts from, including Claude Opus 5.5, don't have. It requires 30-day data retention unless the organization is eligible to use it with ZDR. The Claude API returns a 400 error for any request that doesn't meet this requirement.

The webmaster should find out which retention arrangement the organization has and whether it makes them eligible for Claude Opus 5.6.